Content that an application has already fetched or cached can go straight into the user message of a Claude Messages API request. Content that has to be looked up at runtime can instead come back from a custom tool in its tool result, which makes the Retrieval-Augmented Generation (RAG) flow dynamic. Either way, the format that makes the material citable by Claude is the `search_result` block. Managed Agents differs from the Messages API here and takes the tool-result route only.